To stop or allow Claude's web searches in Chat and Claude Cowork, an Owner goes to Organization settings > Capabilities and uses the web search switch; anyone on a custom role must also hold a role granting it. Limiting what code run by Claude Cowork can reach is a separate decision under a separate control, called network egress. Changing network egress has no authority over web search, so the two need to be configured independently.